When you want only one category of limits from the Claude Rate Limits API, such as just the batch limits, filter in the request itself. The organization and workspace list endpoints each take an optional filter whose six accepted values are `web_search`, `skills`, `files`, `token_count`, `batch`, and `model_group`. That filter is the `group_type` query parameter. With the Python SDK, looping over the result pulls further pages as needed:

```python
client = anthropic.Anthropic()

for entry in client.organization.rate_limits.list(group_type="batch"):
    for limit in entry.limits:
        print(f"{limit.type}: {limit.value}")
```